**`Prompt is too long` after stopping a compaction**

`Prompt is too long` can appear in Claude Code right after you stop Claude while it is compacting the conversation. Your conversation is unchanged and still large enough to need compacting. Run `/compact` and send your message again. Before v2.1.304, stopping at that moment could end the turn with this error, so update Claude Code to v2.1.304 or later to keep it from recurring.